A freelance developer is building a booking app for a yoga studio. She writes the code with Claude Code, but the app's backend runs on Google Firebase, and she wants a way to reach that backend from the place where she already works.

The Firebase plugin in the Claude plugin marketplace is made for this. Its listing, at claude.com/marketplace/plugins/firebase, describes it as a "Google Firebase MCP integration" that connects Claude Code directly to Google Firebase. The stated purpose is to let developers build and manage their Firebase backend directly from their development workflow. She installs the plugin, and Claude Code then gains access to Firebase tools automatically. From there she can make requests about the studio app's backend in ordinary sentences, such as "Query all users from my Firestore collection".